**Q: I turned off "Require SSO for Claude" on our Enterprise plan, so SSO is completely gone now, right?**

It isn't gone. That toggle, like its counterpart **Require SSO for Console**, only controls whether single sign-on (SSO) is mandatory. With it off, SSO becomes optional: your users see both "Continue with SSO" and "Continue with email", and the connection to your Identity Provider, such as Okta or Google Workspace, still exists.

Removing SSO entirely is a separate action. With both toggles off, you click "Manage SSO", select "Delete connection" under **Danger zone**, and type DELETE CONNECTION. That deletion can't be undone, and it signs out everyone with an email address on your verified domains. If you only wanted to allow email login, you're already done.